A database programmer building forms for a new trial asks whether to add fields for name and birthday, and how a record gets tied back to a real patient.

The data-protection provisions in Anthropic's clinical-trial-protocol skill (anthropics/life-sciences repository, Section 10.3) leave those fields out. Each participant gets a unique subject identification number, such as "001-001". The study database holds no names, addresses or medical record numbers, and it records age only, without dates of birth.

The link to identity lives in the site master log, which is kept separately in a locked location. Electronic data sit on password-protected, encrypted servers, and paper records stay in locked filing cabinets in a secure area. Data go to the sponsor by encrypted transmission, and routine transmissions contain no Protected Health Information (PHI). Identifiable data, for example for SAE reporting, are sent by secure methods.